**Our team spends most of its week on recruiting. I'm curious what the Rally plugin for Claude actually offers there, both for our own participants and for outside panels.**

Rally's MCP server, listed as the rally-mcp plugin in the Claude marketplace, includes eight tools for recruiting and participants. Two concern recruiting directly: `build_recruiting` and `check_recruiting_feasibility`. Two name external panels: `build_external_panel_audience` and `decide_external_panel_applicants`. The remaining four deal with populations, participants and incentives: `create_population`, `add_people_to_study`, `append_note_to_participant` and `cancel_incentive`. Recruiting is one of the three activities, with synthesis and study planning, that the listing says the plugin is designed to accelerate for research teams.